Setting up laptops for new hires, an IT technician writes a script that installs add-ons for the team's coding assistant. He wants results his script can parse instead of text written for people.

Claude Code 2.1.268 added `--json` output to five plugin subcommands: `claude plugin install`, `uninstall`, `update`, `enable` and `disable`. Each row of the listing below also gained `errorDetails` and `noteDetails` fields:

```bash
claude plugin list --json
```

His script also needs to know where Claude Code keeps its configuration. The same release added `configDirectory` to the output of this command:

```bash
claude auth status --json
```

He appends `--json` to his install and enable calls, reads `errorDetails` and `noteDetails` from the list rows afterwards, and takes `configDirectory` from the auth status output.